# Runbook: Keeping a Tutoring App's Claude Prompt Cache Warm Around Class Times

This runbook covers an interactive tutor on the Claude API (Claude Opus 5.6, Python SDK) whose students arrive in bursts at scheduled class times. The goal is a fast first answer in each session.

**1. Before a class window opens, send the pre-warm.** This request writes the large shared system prompt to the cache and generates nothing.

```python
client.messages.create(
    model="claude-opus-5-6",
    max_tokens=0,
    thinking={"type": "adaptive"},
    output_config={"effort": "high"},
    system=[{
        "type": "text",
        "text": SYSTEM_PROMPT,
        "cache_control": {"type": "ephemeral"},
    }],
    messages=[{"role": "user", "content": "warmup"}],
)
```

The `thinking` and `effort` values shown are examples. Whenever the tutor's live settings change, update these to match, since differing settings can write an entry that student requests never hit.

**2. Confirm the response shape.** Expect an empty `content` list, `stop_reason` equal to `"max_tokens"`, and a filled-in `usage` block. Do not set `stream: true` on this call; that combination returns an `invalid_request_error`.

**3. During class, schedule nothing.** Student requests that arrive more often than every 5 minutes keep the entry alive on their own. While traffic is continuous, meaning requests are at most one TTL (time to live) apart, any additional warm call is a pure extra write.

**4. Across idle gaps longer than the TTL, pick one policy.** Either repeat the pre-warm just under the TTL, which is 5 minutes by default, or switch the cache to `ttl: "1h"` and re-warm less often.

**5. If usage becomes continuous all day, retire the job.** The first real request then warms the cache and every subsequent one hits it, so neither the initial pre-warm nor the interval re-warm is needed.